The tres-export-3rd-party-contacts skill in the TRES Finance plugin for Claude Code specifies how Claude presents the exported workbook. First comes a brief summary with three items: how many unique unidentified addresses were found, the total number of transactions involving those addresses, and a link to the XLSX file. Claude then explains what each of the two tabs, "Contacts" and "Address details", is for.